**My worry with AI scanners is a flood of junk alerts. I heard Claude Security double-checks its own results before showing them. Is that right?**

Yes. Each finding in Claude Security, Anthropic's code vulnerability scanner, passes through what Anthropic calls an adversarial verification pass. In that step Claude challenges its own results, and this happens before the findings are surfaced to the team. The check applies to every finding. Anthropic says the effect runs in two directions: more real issues get reported, and analysts lose less time to false positives. The claim is about fewer false positives, and Anthropic does not say that they disappear entirely.